# Design note: choosing image sizes for a computer toolset driver

**Context.** An agent uses Claude's computer use tool through the beta computer toolset class, `BetaAbstractComputerToolset20260801`, in the Python or TypeScript SDK. The driver, the subclass that operates the desktop, produces images from two tools: `screenshot` and `zoom`. The display in this design is 2560x1440.

**Decision 1: resize in the driver.** The SDK neither reads nor resizes images. If an image exceeds the model's limits, the API rejects it and the run ends. Nothing between the driver and the API fixes an oversized capture, so both `screenshot` and `zoom` scale their output before returning it.

**Decision 2: one screenshot size per session.** Every full screenshot is 1280x720 from start to finish. Claude's points are pixel positions in the screenshots it was given, and the SDK passes them through as they are, so a constant size gives the driver one conversion to apply all session. The `screenshot` tool has no input fields, which means the call itself carries no size.

**Decision 3: match the display's aspect ratio.** 1280x720 has the same proportions as 2560x1440. Each axis differs by a factor of two.

**Decision 4: no coordinate state for `zoom`.** The driver doesn't switch conversion rules after it returns a zoomed image. Points that arrive afterward are still measured against the full screenshot, and the normal mapping handles them.

**Decision 5: plan for long runs.** As a session goes on, a single request can come to hold more than 20 images. Past that count, the API applies a stricter limit to each image. An image size that passed early in a run therefore has to be checked against the stricter limit too, and screenshot history needs managing on long tasks.